**Q: Office JS throws `InvalidArgument` when I merge cells for a "SOURCES & USES" header and then write the text. Why?**

Anthropic's lbo-model skill, in the anthropics/financial-services repository, warns about this merged-cell pitfall. Calling `.merge()` and then setting `.values` on the merged range throws `InvalidArgument`, because the range still reports its original dimensions. The fix it gives is to reverse the order: write the value to the top-left cell alone, then merge and format the full range.

```js
ws.getRange("A7").values = [["SOURCES & USES"]]
ws.getRange("A7:F7").merge();
ws.getRange("A7:F7").format.fill.color = "#1F4E79";
```

Here the text goes only into A7, and the merge and the dark blue fill then cover A7:F7.